This no-extra-review instruction is meant for the system prompt of Claude Sonnet 5.5 at `xhigh` or `max` effort, where the model can start reviewing finished work unprompted:

```text
When the work the user asked for is done and its checks pass, stop and report. Don't start extra rounds of review or hardening on your own, and don't launch reviewer subagents unless the user asked for a review. If you think a deeper review is worth doing, say so at the end.
```

In tests on coding tasks at `max` effort, it stopped the launch of reviewer subagents and reduced session cost by about a third without changing quality. The main agent still begins its own review rounds at times, though less often.